A freight-tracking company runs its Ruby service behind an old proxy that looks for the API key in `X-Api-Key`. After upgrading to the Ruby SDK version for Claude API version `2026-10-21`, which sends the key as `Authorization: Bearer <key>`, the developer writes a middleware, a function that rewrites each outgoing request, to move the key back:

```ruby
send_x_api_key = lambda do |req, nxt|
  next nxt.call(req) unless req.headers["authorization"] == "Bearer #{api_key}"
  nxt.call(req.with(headers: {**req.headers.except("authorization"), "x-api-key" => api_key}))
end
```

With `Anthropic::Client`, this goes in the constructor as `middleware: send_x_api_key`. The tracking service uses `Anthropic::AWSClient`, though, and that class takes no `middleware:` argument. The developer supplies it on every request instead:

```ruby
request_options: {middleware: send_x_api_key}
```

The middleware's first line leaves a request untouched when it doesn't carry the key.